The lead of a small data engineering team wants Claude Code to know the team's naming conventions from the first message of every session. She has seen a colleague's hook, a shell command that Claude Code runs at a lifecycle event, which prints reminders into Claude's context, and she is about to copy it.

Her colleague's setup solves a narrower problem. It is a `SessionStart` hook with the matcher `compact`, and it restores details after compaction, the summarizing that happens when the context window fills up. What she wants is context present at each session start, whether or not anything was summarized. For that goal, CLAUDE.md is the option to consider in Claude Code instead of a `SessionStart` hook, while the `compact` hook remains suited to re-injecting reminders after a compaction.